The skill distribution model, as Anthropic's "The Complete Guide to Building Skills for Claude" described it in January 2026, gave individual users a manual route to a skill. The user downloads the skill folder, zips it if needed, and uploads it to Claude.ai through Settings > Capabilities > Skills. As an alternative, the user can place the folder in the Claude Code skills directory.